A Skill's `name`, set in the frontmatter of the `SKILL.md` file that every Agent Skill needs, draws from three kinds of characters: lowercase letters, numbers and hyphens. The words `anthropic` and `claude` are reserved, and the value cannot contain either one. A value that follows the rules looks like this:

```yaml
name: your-skill-name
```

By the same rules, `nda-review` is valid, while `anthropic-nda-review` and `NDA Review` are not.